### Environment expiry for inactive cloud sessions

Environment expiry affects Claude Code cloud sessions in Anthropic-hosted environments. The session's VM pauses after a period of inactivity and can be reclaimed later. Inactivity includes time the session spends waiting on you in two situations: when an MCP connector tool call needs your approval, and when you need to sign in to an MCP server. The session can expire while it waits in either state.